# Oversize errors that looked harmless in the trial

During a trial in shadow mode, a ceramics studio chain's upload screener returned HTTP `413` for a few big catalogs, and nothing else broke. The developer files it as low priority. The screener is an AI security server for Inference hooks (Claude Enterprise only), receiving file frames from file checks, which are in beta.

The trial hid part of the cost. A rejected file frame is a webhook failure, and a `413` is a failure like any other, never a deny. With failure handling set to **Allow the request**, that catalog proceeds uninspected. Outside shadow mode, these failures also count toward the circuit breaker, and a trip stops prompt checks too.

Before leaving shadow mode, raise the server's body limit to 64 MiB or have an Owner lower **Largest file size (MB)**. To refuse a file, answer HTTP 200 with `{"action": "deny"}`.